**Exercise with solution: the slow first question at a museum kiosk**

**Problem.** A kiosk answers visitors through the Claude API, with a long exhibit catalogue at the start of every prompt. Prompt caching is on. When visitors arrive in a steady stream, answers begin quickly. After the gallery has been empty for a while, the next visitor waits noticeably. A colleague reads the code, sees that caching is configured, and declares it healthy. (a) Explain the pattern. (b) List the options. (c) Assess the colleague's claim.

**Solution.**

(a) A call that reads the cache skips reprocessing the prefix, here the catalogue, so its time to first token (TTFT, the wait before output starts) drops. The time saved grows with the cached part of the prompt, and a long catalogue can make it large. A cache entry lasts for a limited duration, so the likely explanation is that the first request after the quiet spell finds nothing to read.

(b) Pre-warming prepares the cache ahead of that first request. It is justified only where the request is user-visible, and a visitor standing at the screen meets that condition. A longer cache duration (TTL) or keep-alives would close the same gap. None of the three is free: each is billed, so a full answer sets each option's cost next to the seconds it saves.

(c) The claim is unproven. Code review shows intent, while the usage data shows whether calls actually read the cache. Compare usage for busy-period calls with usage for first calls after a lull. If cache reads also fall during busy periods for no visible reason, Cache Diagnostics shows what changed.